Rafael's Windows support-call app announces that it has joined, and then stops reacting to events. He had put a ten-second wait inside the handler for the join. The Windows troubleshooting guide in the Zoom plugin for Claude shows this mistake, in two forms, for the Zoom Video SDK:

```cpp
void onSessionJoin() override {
    // This blocks the message loop!
    std::this_thread::sleep_for(std::chrono::seconds(10));

    // Or this:
    while (waiting) { }  // Infinite loop blocks everything
}
```

The message loop is the code that retrieves and dispatches the Windows messages through which the SDK delivers callbacks. A blocking call inside a callback blocks that loop and prevents message processing, and an infinite loop blocks everything. The guide's fix is to keep callbacks fast and to use async or threading for long operations, so Rafael moves the slow work out of `onSessionJoin()`.